A board-game design tool lets its user abort a playtest simulation. The code sends the stop request, closes the connection straight away and prints "Stopped", while the agent may still be working.

In Claude Managed Agents the pattern is send, then drain. After `user.interrupt`, a session runs on to a safe boundary, so the client keeps reading events until the session is truly done. With the TypeScript SDK:

```ts
const stream = await client.beta.sessions.events.stream(session.id)

await client.beta.sessions.events.send(session.id, {
  events: [{ type: 'user.interrupt' }],
})

for await (const event of stream) {
  if (event.type === 'session.status_terminated') break
  if (
    event.type === 'session.status_idle' &&
    event.stop_reason.type !== 'requires_action'
  ) break
}
```

Idle alone is not enough to break on: `requires_action` means the agent is waiting on a client event, such as a tool confirmation. The server can also end a quiet stream with no error, so "Stopped" should print only after one of the two breaks.